A path that the file tools refuse is not thereby closed to the shell. In Claude Managed Agents with a `self_hosted` environment, an agent's `edit` call on a file under a read-only directory is rejected, but the same list does nothing to a command that targets that file from the shell. The reason is the scope of the SDK's `AgentToolContext` guardrail: it applies to `read`, `write`, `edit`, `glob` and `grep` only. The unconfined tool is `bash`, to which neither `allowed_roots` nor `read_only_roots` applies.